**`account_ids[]`, `service_account_ids[]`, and `context_window[]` after migration**

`account_ids[]` and `service_account_ids[]`, filters of Claude's legacy Usage and Cost API, merge into `actor_ids[]` in the beta Usage and Cost Analytics API, which takes the same tagged IDs. The legacy groupings `group_by[]=account_id` and `group_by[]=service_account_id` give way to `group_by[]=actor` or `group_by[]=actor_type`. To read the identity from a result, use `actor.user_id` or `actor.service_account_id`. The context window filter also changes name, from `context_window[]` to `context_windows[]`.